**Matching IDs to federation inputs**

When the Claude Code GitHub Action authenticates by workload identity federation (trading a GitHub OIDC token for Claude API access), an ID's prefix shows where it belongs. A value starting with `fdrl_` is the federation rule ID and goes in `anthropic_federation_rule_id`. A `svac_` value goes in `anthropic_service_account_id`, which is optional, since the Claude Console rule already targets a service account. A `wrkspc_` value goes in `anthropic_workspace_id`, which is optional if the rule targets a single workspace. The Anthropic organization ID goes in `anthropic_organization_id`.

```yaml
anthropic_federation_rule_id: fdrl_...
anthropic_service_account_id: svac_...
anthropic_workspace_id: wrkspc_...
```